The `enabled` key in a hookify rule's frontmatter switches the rule on and off. Each rule in the hookify plugin is stored in a `.local.md` file. Editing that file to set `enabled: false` disables the rule temporarily, and setting `enabled: true` re-enables it. Hookify also provides an interactive command for enabling and disabling existing rules:

```
/hookify:configure
```